**When Claude Code gave me multiple-choice questions in the terminal, I used "Chat about this" if no option fit. It's gone. How do I give my own answer?**

Just start typing on any option. Claude Code 2.1.339 (December 7, 2026) improved Claude's multiple-choice questions so that typing on an option lets you answer in your own words. If you'd rather continue in the normal prompt, press Esc, which moves the text you typed over to it.

That release removed two things from Claude's questions in the terminal: the "Chat about this" row you remember, and option previews. Their absence on 2.1.339 or later is intended and doesn't mean anything is broken.